**Making consultations predictable across coding runs**

Consistent timing, with roughly two or three consultations of a stronger model per coding task, is what a particular prompt layout on the Claude API aims for. The developer opens with instructions on when to ask, follows them immediately with instructions on what to do with the answer, and lets any other mention of the advisor come later in the executor's system prompt. This pair of blocks is Anthropic's suggested system prompt for the advisor tool (`advisor_20260301`, beta), in which a faster executor model consults a higher-intelligence one.